**Q: I assumed Claude for Manufacturing fills in the approver's name from whoever is logged in. Isn't that where its approval records get the name?**

No. An approval record notes things such as who released a quote, who chose a supplier, or who confirmed a part model at Gate 3, the design confirmation in Chain 1. Under the plugin's `approval-gates.md`, the record names the person who said yes, using the name that person gave. If they have not said who they are, the skill asks in the same turn. The name is never taken from the session account, an email address or git config. When the person declines to give a name, the record says `not given`.